`KJUR.jws.JWS.sign`, from the `jsrsasign` library, is the function that signs the Zoom Cobrowse SDK token in the Zoom plugin's customer support co-browsing guide (anthropics/knowledge-work-plugins). Signing happens on the server, with the HS256 algorithm and the secret in `process.env.ZOOM_SDK_SECRET`. The example gives the token a life of 2 hours, counted from `iat`, the issue time in seconds. Here `payload` is the object of token fields, which includes `iat` and `exp`.

```javascript
const { KJUR } = require('jsrsasign');
const iat = Math.floor(Date.now() / 1000);
const exp = iat + 60 * 60 * 2; // 2 hours

const token = KJUR.jws.JWS.sign('HS256',
  JSON.stringify({ alg: 'HS256', typ: 'JWT' }),
  JSON.stringify(payload),
  process.env.ZOOM_SDK_SECRET
);
```